**How to enter data into a 3-statement template without breaking it**

This procedure comes from the 3-statement-model skill in Anthropic's anthropics/financial-services repository, which instructs Claude on populating Excel templates that link an Income Statement, Balance Sheet and Cash Flow Statement.

**Follow five steps in order**

1. Find the exact cells designated for input, which are usually highlighted or labeled.
2. Enter historical data first, then check that the formulas calculate correctly for those periods.
3. Enter the assumption drivers that feed the forecast calculations.
4. Review the calculated outputs to confirm that the formulas work as intended.
5. If a formula cell has to be modified, document the original formula before changing it.

**Keep to the golden rules throughout**

- Edit input cells only. A formula is never overwritten unless replacing it is the intention.
- Paste copied data with Paste Values (Ctrl+Shift+V).
- Check whether the template is in thousands, millions or actual values before entering numbers, and match it.
- Follow the template's existing sign convention, for example whether expenses are positive or negative.
- Turn on Enable Iterative Calculation if the template uses iterative calculations.

**Handle pre-built formulas carefully**

A partly filled template may display #REF! or #DIV/0! where formulas point to cells that have not been populated yet. The skill says to expect these temporary errors until all inputs are complete. When a formula gives an unexpected result, trace its precedents, meaning the cells it draws from, to locate the missing or incorrect input. The skill also warns never to delete a row or column without first checking for formula dependencies across all tabs.